Marcus leads an identity and access management group, and his manager approves training time only when something usable comes back to the team. He needs to say in advance what he will have in hand once the session ends.

For the Cyber 101 virtual workshop that Anthropic runs with its partner Tenex, the take-home items are stated up front. Attendees keep the triage skill and the prompts from the session, ready to use with their team, and they leave with a clear first step. Triage in this workshop means working with Claude to sort security findings, rank what matters and decide who fixes what. Marcus can list three things in his request: the triage skill, the prompts and the first step.